IAM Identity Center is the AWS service that Claude Desktop on 3P with Amazon Bedrock signs users in through when in-app AWS sign-in is enabled. After the AWS access portal opens in the system browser, Identity Center redirects the user to the identity provider that the organization has configured. That provider can be Entra ID, Okta, Google Workspace, or the directory built into Identity Center itself. The destination follows the organization's Identity Center setup.